Broken lines in design patent drawings mark unclaimed environmental context, while solid lines mark the features the patent claims. The infringement-triage skill in the ip-legal plugin of Anthropic's claude-for-legal repository builds a check on this convention. In a design patent triage, it instructs Claude to flag whether the alleged copying falls in claimed (solid-line) territory or in unclaimed (broken-line) territory. The result is a flag for attorney review, not a finding of infringement.